**Can thinking be switched off on Claude Sonnet 5.6?**

*Short classification calls. No reasoning needed. How do I disable thinking, or cap it with `budget_tokens`?*

Neither approach matches how Claude Sonnet 5.6 works. It uses adaptive thinking, a mode in which the model itself decides how much to think, and on this model adaptive thinking is always on.

The `budget_tokens` setting belongs to extended thinking, the manual mode found on earlier models. On Claude Sonnet 5.6 the control you have is the effort parameter, which steers how deeply the model thinks. If you leave it unset on the Claude API, effort defaults to `medium`. Thinking effort is also one of the factors that affect actual latency, so it is the setting to examine for quick calls.